**We disallowed an inference geography and now a session returns 400**

*Our workspace settings changed and no longer allow the inference geography that one of our Claude Managed Agents sessions uses. It's an async tools session on the beta. Messages fail. Am I locked out completely?*

Not completely. When the workspace doesn't allow the session's inference geography, a `user.message` event is rejected with status 400. An answer that you send to a call might hit the same error, so plan for that path failing as well.

Interrupting still works: you can interrupt the agent while the geography remains disallowed. To fix the rejected messages, allow that geography in the workspace again.